To keep the full conversation behind each graded case, an eval made with `/claude-api build-eval` for a Claude-powered app stores the turns in order as a JSON list. A trading assistant asked for a price yields five turns: system prompt, question, tool call, tool result and answer.

```json
[
  {"role": "system", "content": "You are a helpful trading assistant."},
  {"role": "user", "content": "What's AAPL trading at?"},
  {"role": "tool_call", "name": "get_quote",
   "content": "{\n  \"symbol\": \"AAPL\"\n}",
   "thinking": "Need the current price."},
  {"role": "tool_result", "content": "{\"price\": 187.42}"},
  {"role": "assistant", "content": "AAPL is trading at $187.42."}
]
```

The eval runner, the script that executes the app on each input, saves this list as `traces/<id>_rep<k>.json`.